**Claude Desktop plugins and skills appearing in Claude Code**

Plugins and skills from Claude Desktop can show up in Claude Code running on Foundry, Vertex, Bedrock or a gateway on the same computer. Release 2.1.359, dated January 5, 2027, started this, and it takes effect only when Claude Desktop is also on 2.1.359. Uninstalling Claude Desktop does not remove them. The off switch is a pair of settings, both set to `false`: `syncClaudeAiPlugins` and `syncClaudeAiSkills`.